To keep configuration simple, the developer of a résumé-feedback tool reuses one environment variable for everything. It holds the key that sends prompts to Claude models, and he plans to point it at the endpoints that report organization events as well.

Those endpoints belong to the Compliance API, under `/v1/compliance/*`, and a regular Claude API key does not authenticate calls there. The prefix shows which kind of key is which:

| Prefix | Key | Works with the Compliance API? |
| --- | --- | --- |
| `sk-ant-api03-...` | Claude API key, for calls to Claude models | No |
| `sk-ant-api01-...` | Compliance Access Key | Yes |
| `sk-ant-admin01-...` | Admin API key | Yes |

He needs a second variable holding a Compliance Access Key or an Admin API key. On Claude Models on Google Cloud (Anthropic managed) and Claude Platform on AWS, the platform's credentials replace the key.